While connecting a campsite-reservation assistant to the Claude API, a developer registered the company's bare Okta address as the token issuer. Okta hands out tokens without complaint, but each attempt to swap one for Anthropic access ends in `401` `Authentication failed`.

Among Okta-side causes of a failed Workload Identity Federation (WIF) exchange, an `issuer_url` mismatch is the most common. The federation issuer's URL must include the `/oauth2/<auth-server-id>` path of a custom authorization server, or `/oauth2/default` for the built-in default one:

```json
{
  "name": "okta-prod",
  "issuer_url": "https://acme.okta.com/oauth2/aus1a2b3c4d5e6f7g8h9",
  "jwks": { "type": "discovery" }
}
```

The Okta org authorization server, whose token endpoint is `/oauth2/v1/token` with no server ID, is not usable: Okta publishes no signing keys for its tokens, so external parties cannot validate them. Custom authorization servers require API Access Management on the Okta organization. The Claude Console's authentication history page shows the actual deny reason.